Enterprise Frontier Safeguards (EFS) access, in beta on Claude Models on Google Cloud (Anthropic managed), means that workspaces configured to retain data may keep copies of your API requests and responses, either in Anthropic-managed storage or in your own bucket. Your team can read a copy only if you connect **Safety Case and Transcript storage** or Anthropic flags it for your review. Changing workspace or organization settings later doesn't remove copies already kept.